**Q: I heard Claude Code runners treat git's SSL environment variables specially. Does that affect every self-hosted runner, and is there a minimum version?**

It affects a specific setup. The special handling applies when you set `GIT_SSL_CAINFO` or `GIT_SSL_NO_VERIFY` in the environment of a runner whose sessions use Anthropic-managed git. That is the mode, enabled with `--use-anthropic-git-proxy`, where the runner's clone and the session's fetches and pushes go through Anthropic. Setting either one of the two variables is enough.

The runner must run Claude Code v2.1.283 or later for the handling to apply. With it, the runner treats the variable separately for its own clone and fetches, for git inside the session and for lifecycle hooks. Self-hosted environments are in public beta on Team and Enterprise plans.